# Briefing: Spotify and the Claude Agent SDK

**The customer.** Anthropic's case study calls Spotify the world's most popular audio streaming subscription service. It counts more than 713 million users across 180+ markets, with access to over 100 million tracks, 7 million podcast titles and 350,000 audiobooks.

**The product.** The Claude Agent SDK is a collection of tools that helps developers build agents on top of Claude Code.

**The deployment.** In July 2025, Spotify integrated the SDK into Fleet Management, its framework for applying code changes across many repositories at once. The integration took the form of a background coding agent, which operates autonomously from an engineer's natural language prompt through to a merged pull request.

**The reported results.** Two figures headline the case study. The first is a saving of up to 90% of engineering time on complex code migrations, measured against the time engineers would spend writing those migrations manually. That percentage is an upper bound, and it applies to migration work specifically. The second is more than 650 agent-generated pull requests per month, a count of pull requests that were merged into production.

**What Spotify said.** Senior Staff Engineer Max Charas said that Spotify's engineers could now run fleet-wide migrations at a pace that had not been possible before. In his words, "It's a promising sign of how AI can reduce the complexity of maintaining large code bases and a clear signal of how AI is reshaping development velocity."